**Inline agents: who defines them and what they inherit**

Inline agents in Claude Managed Agents (beta) are not saved. The session's agent defines one when it delegates, or a workflow defines one when it hands out work and writes a system prompt for it. Model, tools, MCP servers, and skills come from the agent that the session runs. Two switches control them: `subagents.inline_agents` for delegation and `workflows.inline_agents` for dynamic workflows. With the `multiagent_20261001` type, which is unavailable on Amazon Bedrock, both switches start out on.